**When to replace the key and restart the Agent Proxy**

A new key followed by a restart is the fix when Claude Code's self-hosted Agent Proxy holds an Agent Proxy key that is unrecognized, revoked, expired, or wrong. Confirm this cause on the `API:` line that `claude self-hosted-agent-proxy doctor` prints. It reads `this key doesn't match our records` or `refused the agent proxy key`. A third wording, `refused to trade the agent proxy key`, counts only if its reason is an unrecognized key or a revoked key or token.